Verification failure is the correct classification when the Access Transparency transparency log (beta, read through the Compliance API) can no longer prove that it extends a checkpoint it once signed for you. A checkpoint is the log's signed commitment to all entries up to that point, and a consistency proof from `GET /v1/compliance/transparency_log/consistency` is how the log shows it extends one. Do not record the missing proof as a usage error.